**Q: One of my names just reported. What does the morning-note skill in anthropics/financial-services produce for that?**

When a coverage company has reported, the skill's Quick Takes on Earnings step tells Claude to give a quick reaction in three parts. First comes a table:

```
| Metric | Consensus | Actual | Beat/Miss |
|---|---|---|---|
| Revenue | | | |
| EPS | | | |
| [Key metric] | | | |
| Guidance | | | |
```

Next is "Our Take", 2-3 sentences on whether the result is good or bad for the stock and whether it changes the thesis. Last is "Action", which addresses whether to maintain, upgrade or downgrade the rating and whether to adjust the price target.